**Could someone paste a complete Java class with constraints for Claude structured outputs, imports included? My IDE can't tell which `Schema` I mean.**

The Claude Java SDK reads the Swagger Core (OpenAPI 3) annotations from the `io.swagger.v3.oas.annotations.media` package:

```java
import io.swagger.v3.oas.annotations.media.ArraySchema;
import io.swagger.v3.oas.annotations.media.Schema;

static class Article {

    @ArraySchema(minItems = 1)
    public List<String> authors;

    public String title;

    @Schema(format = "date")
    public String publicationDate;

    public int pageCount;
}
```

`@ArraySchema(minItems = 1)` constrains the `authors` list to at least one element, and `@Schema(format = "date")` sets the format of the `publicationDate` string. The `title` and `pageCount` fields need no annotation, since `public` fields are included by default. Local validation catches unsupported constraint keywords but not unsupported values, so a bad `"format"` value might pass locally and cause a remote error.